Because agents in Claude Managed Agents are versioned, a Ruby developer starting a session may want to state the version as well as the ID. Passing `agent: agent.id` gives the ID alone. Passing a hash gives both, and that hash is the typed form `{type: "agent", id: agent.id, version: agent.version}`. The same `client.beta.sessions.create` call can label the session with `title:`, for example `"Quickstart session"`, and can take `async_tools: {type: "enabled"}`.

```ruby
agent_ref = {type: "agent", id: agent.id, version: agent.version}

session = client.beta.sessions.create(
  agent: agent_ref,
  environment_id: environment.id,
  async_tools: {type: "enabled"},
  title: "Quickstart session"
)
```